**Letting Claude Desktop users create their own remote machine**

An organization with a command-line tool that provisions machines can let Claude Desktop users create one and open an SSH session on it, which runs Claude Code remotely. The tool has two jobs: build the machine and print its host. The administrator writes the program and its arguments into the `command` field of an `sshHostCommands` settings entry. Desktop never stops or deletes the machines made this way, so each one keeps running, and can keep costing money, until someone deletes it with the same tool.